While reviewing deployment files for a library catalogue chatbot, a developer finds this line and wonders whether it is a placeholder someone forgot to replace:

```bash
export ANTHROPIC_WORKSPACE_ID="default"
```

The value is real but deprecated. The chatbot authenticates to the Claude API through Workload Identity Federation (WIF), which exchanges an identity provider's JWT for a short-lived Anthropic token scoped to a workspace. Both the `ANTHROPIC_WORKSPACE_ID` variable read by the Anthropic SDK and the `workspace_id` field of `POST /v1/oauth/token` accept the literal `default`, which selects the organization's Default Workspace.

The current form names the Default Workspace by its own tagged ID, like any other workspace. To keep the same workspace and leave the deprecated form behind, the developer changes the line to:

```bash
export ANTHROPIC_WORKSPACE_ID="wrkspc_..."
```